**Validating what the model sends to a desktop driver**

A point that lies off the display should be rejected and not clamped to the nearest edge. The same goes for a field that is absent or badly formed, and for `duration`, `repeat` or `scroll_amount` values your backend should not carry out. None of this is caught for you, as the Anthropic TypeScript SDK passes `input` to beta computer toolset (`computer_toolset_20260801`) tools unchecked. Each tool method signals the rejection by throwing `ToolError`, exported by `@anthropic-ai/sdk/helpers/beta/toolsets`.